Finding out who belongs to a Claude API workspace, and adding someone to it, both involve the path `/v1/organizations/workspaces/{workspace_id}/members`. Adding a member means sending `POST` to that path, which is the Create Workspace Member endpoint. Viewing the membership means sending `GET` to it, which is the List Workspace Members endpoint. Neither path includes a user ID; the only path parameter is the workspace's ID.